# Decision Guide: Which Asana Credential Should Claude Tag Use?

An admin preparing the Claude Tag Asana connector has three apparent ways to authenticate. Only one is recommended.

**An employee's own token: no.** Claude connects to Asana with its own credential, not a person's. A token generated from a team lead's account does not match that model.

**An Asana service account token: avoid it.** Service account tokens carry organization-wide access, and Asana's guidance is to avoid them.

**A personal access token from a dedicated seat: yes.** Create an Asana seat that exists for Claude, add it to only the projects and teams Claude needs, and create the personal access token from that seat. The recommendation is identical on every Asana plan, so the choice does not depend on which plan your organization has.

Suppose Claude will file tasks for a mobile team that works in two Asana projects. The dedicated seat gets those two projects and nothing else, and the token created from it is the one you use.

Once you have the token, paste it into the connect form field labeled **Claude's personal access token**. The form's other field, **Allowed websites**, arrives preset to `app.asana.com`. After you save, the Agent Proxy handles the token by injecting it at the network boundary, which lies outside the sandbox.